Reaching a user-approved direction with earlier work in view is the aim of one skill in the XMemo memory plugin for Claude. Before producing distinct options and testing them, the skill draws on XMemo to recall earlier goals, constraints, decisions, and approaches that failed. The plugin's Claude marketplace listing calls this skill `brainstorm` and describes it as a structured, XMemo-grounded session.